Tomás maintains the booking system of a small ferry company and wants to package his own Claude Code extension for that one codebase. He assumed he would first have to set up a catalog to install it from, which seemed excessive for a single add-on.

Claude Code 2.1.157, released May 29, 2026, removed that step. From that version, plugins placed in `.claude/skills` directories were loaded automatically, with no marketplace required. The same release added a command that scaffolds a new plugin, meaning it generates the starting structure, in `.claude/skills`:

```bash
claude plugin init ferry-tools
```

The general form is `claude plugin init <name>`, and `ferry-tools` is the name Tomás picked. Because the scaffold landed in `.claude/skills`, the directory that Claude Code had begun loading plugins from, he needed no marketplace entry for it.